How fast must the answer arrive, and how good must it be? Answering both questions for a specific use case guides model choice on the Claude API, and that choice is a very direct lever on latency (the model's time to process a prompt and respond). Where speed is critical, Anthropic points to the model that responds fastest and still keeps high intelligence. That model is Claude Haiku 5.5, requested with the ID `claude-haiku-5-5`.